**Which image formats does my MCP client need to handle for server icons? I was going to support only SVG.**

SVG alone isn't enough. In Model Context Protocol (MCP) version 2026-07-28, the `Implementation` interface (which describes an MCP implementation) has an optional `icons` field, an array of sized `Icon` objects that a client can display in a user interface. A client that supports rendering icons MUST support at least `image/png` and `image/jpeg` (and `image/jpg`), which are safe and universally compatible.

Two more types are at the SHOULD level: `image/svg+xml` and `image/webp`. SVG is scalable but requires security precautions, and WebP is a modern, efficient format. All of these requirements apply only to clients that render icons.